A museum guide app moved its exhibit notes out of the prompt and behind a lookup tool. The first Claude API call became smaller, yet visitors now wait longer for a finished answer. This outcome is a known risk of reducing input: the model may spend turns fetching what it previously read inline.

The caution applies to each way of giving Claude less to read. Trimming the prompt, deferring content with tool search or skills, and efficient access through targeted tools or code execution can all add a call or add tokens elsewhere. A lower input count on one request therefore does not prove that the app is faster. The developer should time the wait that visitors actually feel, score the answers on an eval and let those results determine whether the lookup tool stays or the notes return to the prompt.